# Decision guide: which Claude Code scheduling option to use

Claude Code can run on a schedule to automate work that repeats, such as morning PR reviews, overnight CI failure analysis, weekly dependency audits, or syncing docs after PRs merge. There are three options: cloud scheduled tasks, Desktop scheduled tasks, and the `/loop` command. These questions separate them.

**Must the work continue while your computer is off?**
Choose a cloud scheduled task. These tasks, formerly called routines, run in the cloud and keep running when your machine is shut down. Overnight CI failure analysis fits this option if your laptop is off at night.

**Should an event start the work?**
Cloud scheduled tasks cover this too, because they can also trigger on API calls or GitHub events.

**Does the work depend on files or tools on your own machine?**
Choose a Desktop scheduled task. It runs on your machine, with direct access to your local files and tools.

**Do you only need quick polling during a terminal session?**
Use `/loop`, which repeats a prompt within a Claude Code CLI session.

| Option | Where it runs | Distinguishing property |
| - | - | - |
| Cloud scheduled task | The cloud | Keeps running with the computer off; API and GitHub triggers |
| Desktop scheduled task | Your machine | Direct access to local files and tools |
| `/loop` | A CLI session | Repeats a prompt for quick polling |

The place where you create a cloud task is separate from the place where it runs. You can create a cloud scheduled task from the web, from the Desktop app, or by running `/schedule` in the CLI, and in each case it runs in the cloud.